# MCP Governance working group

Governance is the Model Context Protocol (MCP) working group that refines, documents, and stewards MCP governance processes and community values. Sarah Novotny (GitHub `sarahnovotny`) is its one lead. The group's Discord channel is `#governance-wg`, and, as with every MCP working group, a charter sets its scope, leads, and operations.